A payroll specialist remembers researching a National Insurance point some weeks ago. A client has now raised it again, and she wants her earlier work, the exact wording it relied on, and a related document from her firm, without starting over.

Revax, the AI tax research assistant in the Claude marketplace, offers three functions alongside full research that fit this case. Access to the user's own past research conversations lets her return to the earlier exchange. Retrieval of cited passages brings back the text behind a citation, which Revax provides so that users can verify every claim. Fast document search runs across the connected knowledge base, where she can look for the firm's document.

The Revax MCP, which connects the platform to Claude, lists tools whose names correspond, among them `search_my_conversations`, `get_excerpt` and `search_documents`.